**I removed one of the plugins our company auto-installs in Claude Desktop, and after the switch to the admin console it's back and enabled. Is that a bug?**

No, it's what earlier versions do. Automatic import, which copies your earlier work into the Enterprise Admin Console organization, carries over your choice to turn off or remove an automatically installed organization plugin only with Claude Desktop 20.10192.0 or later. On versions before 20.10192.0, those plugins are installed and turned on again after the move. Your device most likely migrated on an earlier version. Admins who want these choices preserved should have devices on Claude Desktop 20.10192.0 or later when they migrate.